**Reusing Claude Code's machinery in your own program**

Suppose you are writing a production AI agent in TypeScript or Python and want it to run on what already drives Claude Code, meaning the same set of tools, the same agent loop, and the same way of managing context. Anthropic makes those pieces programmable as a library, and that library is called the Claude Agent SDK.